An email client suggests subject lines as people type, and its developer wants Claude to skip reasoning entirely for such a small job. She plans to send one setting to whichever model the user has selected:

```
thinking: {type: "disabled"}
```

This setting turns thinking off, but not every Claude model takes it. The Models API reports acceptance in each model's `capabilities` object as `thinking.types.disabled.supported`. A value of `false` means the model rejects `"disabled"` with a 400 error; Claude Sonnet 5.5 is one such model. A model that doesn't support thinking at all reports `true`.

The client should read the flag first and omit the setting where it is `false`. A `true` value still leaves room for rejection, for instance when the request uses an effort level that the model doesn't allow with thinking off.